**Design note: standardizing Claude Code effort across an organization**

*Goal.* Give engineers a consistent starting amount of reasoning. Claude Code adjusts reasoning through the effort level or the extended thinking settings, and this note covers effort, which steers adaptive reasoning: on each step the model weighs task complexity and decides whether and how much to think.

*Starting point.* With no configuration, the level follows the model. It is `medium` on Fable 5.2, Opus 5.5 and later, Sonnet 5.5 and later, and Haiku 5.5, `xhigh` on Opus 4.7, and `high` on other models that support effort.

*What engineers save themselves.* In an interactive session on their own machine, choosing `low`, `medium`, `high`, or `xhigh` and pressing `Enter` in the `/effort` slider or `/model` picker stores it as their default, as does typing a level after `/effort`. These values live per model under `modelSettings` in user settings. Pressing `s` instead, available from Claude Code v2.1.257, limits the choice to the session.

*Option A: set an organization default level.* A default effort level attached to the organization default model replaces the built-in default when people run that model. It acts as the model's default, so a level saved in an engineer's settings is consulted ahead of it.

*Option B: also turn on the override.* An Owner enables **Always start with the default model and effort level** at claude.ai/admin-settings/models. The Owner's default level then overrides the level in user, project, and local settings.

*Limit of both options.* The level applies to the organization default model only. Other models keep their saved or built-in levels.